A field marketer comes back from a trade show with a spreadsheet of booth visitors and wants to know which ones are worth a sales call. The prospect skill in the partner-built Common Room plugin covers this request. It lives in Anthropic's GitHub repository anthropics/knowledge-work-plugins, at `partner-built/common-room/skills/prospect/SKILL.md`. The skill builds targeted account or contact lists with Common Room's Prospector, then saves the ones that fit to Common Room and to a segment.

It triggers on list-building requests, so the marketer can write "qualify this attendee list", "score these domains" or "which of these leads fit our ICP", where ICP describes who the company sells to. Requests that start from criteria also trigger it, such as "build a prospect list" or "show me companies hiring [role]".